Someone who wants to plan a check of Semrush API quota, entitlement, licensing and read-only queries, with no requests executed along the way, has a matching skill in the Claude marketplace. The Semrush Skills - Automations.app plugin, whose scope includes API cost review, lists this planning task under the skill name `semrush-api-budget-review`.